**`SDKTaskNotificationMessage` and `TaskNotificationMessage`**

`SDKTaskNotificationMessage` (TypeScript) and `TaskNotificationMessage` (Python) are task system messages in the Claude Agent SDK. They report background tasks such as backgrounded commands and subagents. Despite the word "task" in their names, they are not how todo changes arrive. Activity on Claude's todo list shows up in the message stream as `tool_use` blocks inside assistant messages, for example calls to `TaskCreate` and `TaskUpdate`, provided that the session has the task-tracking tools.